**When a Claude for M365 connection or sign-in misbehaves**

A sign-in or admin-consent loop, an Office add-in that never appears, a failed connection, or old config lingering after a manifest update all point an admin to the same tool. It starts from the symptom, can interpret the text copied with "Copy error details" on the connection-failed screen, and describes how each connection path operates, so most third-party platform questions can be resolved without escalating. That tool is the `claude-for-msft-365-install` plugin's slash command `/claude-for-msft-365-install:debug`.